**Two teams read sessions from sandbox code, and only one gets errors**

*Both teams run Managed Agents in cloud sandboxes with `limited` networking, with nearly identical scripts that read a session through the Claude API. Team A is fine and Team B is rejected. Where do I look?*

Look at which Claude organization owns each team's key. Some calls restricted from limited sandboxes in Managed Agents (beta) fail only when another organization owns the key, and reading a session is one of them. With a key from the organization that runs the session, the read is not affected; with another organization's key, it fails. If Team B's key is from another organization, move that call out of the sandbox. Do not replace the key with one from the session's organization.